A new operations analyst kept asking how a work-management tool could know which task blocked another and who was responsible for each. In Asana, the answer is the Work Graph® model. It places every task, project, goal, and conversation on a web of relationships, and it records defined owners, contributors, and dependencies. According to Anthropic's September 29, 2026 article on Asana's human-agent teams, the model predates Asana's AI agents. For years before introducing agents, Asana's teams iterated on ways to encode structure and accountability into how teams work together, and the Work Graph was what they ultimately built. The analyst's two questions correspond to two things the model tracks: who is responsible appears as a defined owner, and what blocks what appears as a dependency.